Anthropic's webinar "Scaling Claude with Cost Controls" sets out to make spend under consumption pricing predictable for Claude Enterprise. Its approach is a lightweight setup that a single admin can turn on the same day. That setup has four parts: model defaults, per-teammate spend visibility, natural language cost answers from Analytics Chat, and usage and cost reporting through the Analytics API.